An engineer at an HVAC field-service app is writing the message that will accompany a portal link to the company's admin, who tends to skip any step that looks finished already.

For zero data retention (ZDR) for end customers on Amazon Bedrock, two steps in Anthropic's Verification Portal are required even when they seem done. Within 10 minutes after the portal opens, the admin does the following:

1. Signs in to the chosen Anthropic organization, even if the browser is already signed in.
2. Links the AWS account, even if it's already linked to this organization, and chooses **Customer use** if the portal asks what the account is used for.
3. Accepts the **Platform Zero Data Retention terms**.

Only the third step has an exemption: if the company has already accepted those terms, linking the account is enough.